**Q: My analyzer subagent wants to cut a block from our Claude app's system prompt and lists the eval cases that should recover. Anything missing from that proposal?**

Yes, the cases it expects to regress. Transcripts show what a prompt block makes the model do. They don't show what the block prevents, or what it enables without any visible action. A block that quietly stops a mistake leaves nothing in the traces to cite, so the evidence from reading them covers only part of its effect.

For any removal during eval hill-climbing (change the app, rerun the eval, keep or revert), ask the analyzer to name both groups: the cases likely to recover and the cases likely to get worse. Include this steer in its brief.